**Q: To save space, my agent loop keeps only the text of each Claude reply and drops the other blocks before the next call. Any harm?**

A: Yes, that departs from how a conversation is continued. The Claude Messages API is stateless by default, which means every request carries the full conversation history. To continue, add two messages to `messages`. The first is an `assistant` message that holds the response's `content` array exactly as it arrived. The second is the next `user` message. In Python:

```python
messages.append({"role": "assistant", "content": response.content})
messages.append({"role": "user", "content": "Go on to the next step."})
```

Here `response` is the result of the previous `messages.create` call. During tool use, the `thinking` and `tool_use` blocks in that array must go back as they came, so don't filter or rewrite them.